**What a "program" or "grant" from Anthropic is**

A "program" or "grant" is what Anthropic issues to an organization that has applied for one of its verification programs, such as the Cyber Verification Program (CVP), and been approved. It is issued to the organization itself. Before anyone can use it, the organization must assign the program or grant to a group of people within the organization.